An agency account manager handles email for a furniture client. In a typical week he builds a promotion, reworks its copy, calls off one that is no longer wanted, and hands files to colleagues on different platforms. He wants to know which of these jobs has a matching tool.

The Migma plugin for Claude lists these among its tools. For campaigns there are `migma_create_campaign`, `migma_cancel_campaign` and `migma_archive_campaign`. For content there are `migma_edit_email` and `migma_add_knowledge_base`. Five tools cover export:

- `migma_export_html`
- `migma_export_pdf`
- `migma_export_klaviyo`
- `migma_export_mailchimp`
- `migma_export_hubspot`

Two of the export names refer to formats, HTML and PDF. The other three refer to Klaviyo, Mailchimp and HubSpot, the platforms to which Migma can push finished emails.